# Design note: users who belong to several pooled-budget groups in Claude Enterprise

Pooled group budgets, a beta feature of Claude Enterprise plans, give each group a shared monthly amount. A request counts against both a pooled budget and the user's own monthly spend limit, so overlapping group membership raises two separate questions, each with its own setting.

**Which pool pays?** Consider an engineer who is in a broad Engineering group with a $9,000 pooled budget and in a small Search team with a $1,500 pooled budget. With the default order, the largest pooled budget pays first, so Engineering covers the engineer's requests. When it is used up, the next largest pool with usage remaining takes over.

To have the Search team's pool pay first instead:

1. Open Organization settings > Usage.
2. In the Pooled budget priority card, select "Custom order."
3. Arrange the groups with the arrows, putting the most specific team first.
4. Click "Save order."

From then on, the first pooled budget in the list that still has budget remaining pays.

**Which member monthly limit applies?** Budget priority has no say here. For a user in more than one group, the Member limit from groups setting under Spending defaults determines which group's member monthly limit is used.

**What the engineer notices.** Nothing changes until they reach their own monthly spend limit or every pooled budget they can use is used up. At that point the message box shows a message with a "Request more" button, and it says their team's shared budget has run out if the pool is the reason. Neither group's name nor its pooled amount is shown to them, and their request lands under Review requests.